Four steps, in order, restore phone and browser access when the installed Claude Code version couldn't read a reply from the Remote Control server. Remote Control is the feature that provides that access to a local session. Step one is to exit Claude Code. Step two is to run `claude update`. Step three is to resume the conversation with `claude --continue`. Step four is to run `/remote-control` inside the resumed session to reconnect. The message that calls for this sequence is `Remote Control got an unexpected server response`.